**Is there a special permissions language to learn for Claude Platform on AWS, or will my usual AWS skills cover it?**

Your usual skills cover it. Claude Platform on AWS integrates with AWS IAM for access control, so you write standard IAM policy JSON. The `Action` element names the API actions to grant or deny, and the `Resource` element names the workspaces they apply to. This statement uses wildcards in the ARN to match workspaces broadly:

```json
{
  "Effect": "Allow",
  "Action": ["aws-external-anthropic:CreateInference", "aws-external-anthropic:GetWorkspace"],
  "Resource": "arn:aws:aws-external-anthropic:*:*:workspace/*"
}
```

This is only one statement of a working policy. Any principal that calls the API must also be allowed `sts:GetWebIdentityToken` and `sts:TagGetWebIdentityToken`, and account-scoped actions such as `ListWorkspaces` take `"Resource": "*"`.